`await raw.text()` and `await raw.parse()` are the two body reads in the async raw-response pattern of the `anthropic` Python SDK 1.x. The variable `raw` holds the `AsyncAPIResponse` that an async client returns from `.with_raw_response`. The first expression yields the body as text, and the second yields the parsed message. The header lookup between them stays an ordinary subscript.

```python
raw = await client.messages.with_raw_response.create(...)
print(raw.headers["request-id"], await raw.text())
message = await raw.parse()
```

In 0.x those last two lines used `raw.text` and `raw.parse()`, with no `await` on either.